**How does Claude Tag decide which credential to send with a request? Claude never seems to be holding any keys itself.**

The destination decides. Each credential has a rule, its allowed websites, and Agent Proxy (the network boundary between Claude Tag's sandbox and outside systems) compares an outbound request's destination with those rules. On a match, the proxy attaches that credential and forwards the request, and the credential is never placed in the sandbox. There is an exception: an allowed domain can take priority over the credential, as one can over a federated connection. When that happens, and the domain entry permits the HTTP method and path, the request is forwarded without a credential. A blocked domain that applies to the channel can still stop the request.